A freelance translator, Tomasz, is drawing up his monthly business expenses and needs a figure for the Claude subscription he wants, the one with 10 times the Pro plan's weekly usage. He could sign up on his laptop or on his phone, and he assumes the amount is identical either way.

That subscription is the Claude Ultra plan, and it costs $200 per month. The $200 figure applies to web subscriptions only. Mobile pricing may vary depending on the app platform, so the amount shown in a phone app isn't guaranteed to match.

Tomasz can enter $200 a month in his budget if he subscribes on the web. If he prefers to buy through a mobile app, he should read the price displayed there first. For longer-term planning, he should also allow that the price and the plans are subject to change at Anthropic's discretion.